The back office of an online auction platform is written in PHP. Its developer has created and validated the company's own encryption key and now needs the new Claude Platform workspace for sellers' traffic to use it. He is looking for where the key goes in the request.

When an Enterprise Frontier Safeguards (EFS) workspace is created through the Admin API, a customer-managed key is named in `external_key_id`. The PHP spelling is `externalKeyID`. Capitalization differs elsewhere: Java uses `externalKeyId`, while C# and Go use `ExternalKeyID`. The field goes in the same create request that sets `safeguards_storage` and `transcripts_storage` to the company's bucket. Customer-managed keys are optional, so a company without one doesn't set this field. Attaching a key is permanent, which makes it worth confirming that the ID refers to the intended key before the request is sent.